Back-office systems stay on the business's own infrastructure when the anthropics/commerce-agents merchant agent runs on Managed Agents, and the hosted agent's view of them is limited to the result of each call. No change takes effect until someone has answered the platform's approval prompt; before that it is only staged. The component that provides this boundary is an MCP server that the business hosts, reached by the agent over HTTPS with a vault-held credential.